An organization may want to stop Claude Code from picking up the skills, agents, hooks, and MCP servers that developers supply from their personal configuration or from a project. Out of the box nothing prevents this, because the relevant lock is unset until an administrator deploys it. Only managed settings can carry that lock; user, project, and local settings files can't. The key that applies it is `strictPluginOnlyCustomization`.